Suppose a C# service sends the same lengthy instructions to the Claude API with every request and should use prompt caching for them. The instructions go into a `TextBlockParam` inside a concrete `List<TextBlockParam>` assigned to `System`, and that block gets a cache marker. There is no need to type the string `"ephemeral"` anywhere, since the marker class, `CacheControlEphemeral`, sets its `Type` automatically.

```csharp
System = new List<TextBlockParam> {
    new() { Text = longSystemPrompt, CacheControl = new CacheControlEphemeral() },
},
```